Sending a notification from a listener, one of the TypeScript files that handle email events in the Claude Agent SDK email-agent demo (anthropics/claude-agent-sdk-demos), needs only a message string. A `NotifyOptions` value can follow as a second argument but may be left out, and the call resolves to `Promise<void>`. The `ListenerContext` method for this is `notify`:

```typescript
await context.notify("New invoice received");
```